A product manager at an online language school is drafting the "recommended browsers" list for students who join lessons on laptops and phones. She wants versions that can run virtual backgrounds and 720p sending in the Zoom Meeting SDK Web, features that require SharedArrayBuffer, a web API for shared memory. The Zoom plugin's SharedArrayBuffer guide lists full support in Chrome 92+, Edge 92+ and Android Chrome 92+, in Firefox 79+, and in Safari 15.2+ and iOS Safari 15.2+. Each entry carries the same condition: support is with COOP/COEP, meaning the `Cross-Origin-Opener-Policy` and `Cross-Origin-Embedder-Policy` headers that make a page cross-origin isolated. Basic meeting functionality doesn't require SharedArrayBuffer; the SDK works without it, with limited features.